**What happens when a reference file isn't a CSV at all, like a fixed-width file with no separators?**

The fraud-detection skill in Anthropic's anthropics/healthcare repository converts it first. In `fetch-reference.js`, the script that loads reference data, a `zip` source that is fixed-width or otherwise non-CSV declares `preprocess:`. The function `preprocess(dir)` runs ahead of ingest and writes a clean CSV with a header, and `ingest:` then reads that file normally. One such preprocessing function is `fixedWidthToCsv()`.

The `aoc` table is the working example. Its source is fixed-width with no delimiter, so the skill configures it this way:

```
preprocess: fixedWidthToCsv(…)
```

That step produces `aoc.csv`, which is then loaded with a plain `read_csv`.